A Claude Code setup may leave a Foundry resource name in the environment without any accompanying credential. The `ant` CLI accounts for this by not treating `ANTHROPIC_FOUNDRY_RESOURCE` as a signal to route requests to Claude in Microsoft Foundry. To have `ant` select Foundry, pass `--foundry-resource` on the command line, or supply a Foundry key or token, for example through `ANTHROPIC_FOUNDRY_API_KEY` or `ANTHROPIC_FOUNDRY_AUTH_TOKEN`.